**I assumed a quick synchronous HTTP request inside an MCP tool is fine as long as it works. Does the mcp-builder Python guide allow that?**

It doesn't. The quality checklist in the Python MCP guide of Anthropic's mcp-builder skill requires all network operations to use async/await, with no exception listed for small requests. Two Code Quality items reinforce the rule: every async function must be properly defined with `async def`, and HTTP client usage must follow async patterns with proper context managers. The guide lists `httpx` among its key imports, and its best practices say to use `async with` for resources that need cleanup. Tools in the guide's registration pattern are themselves async:

```python
@mcp.tool(name="tool_name", annotations={...})
async def tool_function(params: InputModel) -> str:
    # Implementation
    pass
```